**I assumed the Cognito Forms plugin for Claude is read-only, meaning it just looks up submissions on forms I already built. Correct?**

No, it does more than read. According to its Claude marketplace listing, the Cognito Forms plugin lets you describe the form you need and build it instantly, so you can create new forms. After that, the listing says you can query submissions, pull files and documents, and make entry changes as responses come in. Building forms and changing entries both go beyond looking things up. The plugin's tool list includes `manage_entry` and `set_form_availability` alongside tools such as `get_entry`, `get_file` and `get_document`.